An escape-room franchise keeps its puzzle-design tools in a Claude Console workspace of their own. The engineer linking Claude to a room-layout MCP server has a federation rule ready and wonders whether the rule alone gives access there.

It does not. She is deploying MCP tunnels on Claude Platform (research preview, access by request) with the Anthropic Helm chart and programmatic access through Workload Identity Federation. A tunnel outside the organization's default workspace needs two extra steps.

First, she adds the federation rule's service account to that workspace, because the Tunnels API authorizes against the service account's workspace memberships. Second, she names the workspace in `values.yaml`:

```yaml
api:
  wif:
    federationRuleId: "fdrl_..."
    organizationId: "00000000-0000-0000-0000-000000000000"
    workspaceId: "wrkspc_..."
```

The example values leave `workspaceId` commented out, so she uncomments it and pastes in the real ID.